**I'm building a date picker that feeds `starting_at` on Claude's analytics endpoints. What should my validation enforce?**

Three rules apply to `starting_at` in the Usage and Cost Analytics API, which is in beta:

1. **Format:** an RFC 3339 timestamp with a UTC offset, such as `2026-09-01T00:00:00Z`.
2. **Fixed floor:** on or after January 1, 2026.
3. **Rolling floor:** within the last 456 days.

Both floors must be satisfied, so the earliest selectable date is whichever of the two is later. Compute the rolling one from today's date instead of hardcoding it. The value is inclusive, meaning the range begins at that instant, whereas `ending_at` is exclusive. These rules hold for `GET /v1/organizations/analytics/usage` and `GET /v1/organizations/analytics/cost` alike.